An audio-drama studio outlines episodes with a tool that talks to Amazon Bedrock's `bedrock-runtime` endpoint. Its developer wrote retry logic after an older Opus model refused a beta header, and now wonders whether the Fable and Mythos options carry the same risk when showing writers live progress lines.

Those lines are thinking titles, short descriptions of what Claude is working on that stream during reasoning. On `bedrock-runtime`, the beta covers these models on the Messages API:

* Claude Fable 5.2, Claude Fable 5.1 and Claude Fable 5
* Claude Mythos 5.2 and Claude Mythos 5.1

None of the five carries a header-rejection caveat. That caveat, a possible 400 error, belongs to Claude 4.6 and earlier models on this endpoint. For any of the five, the tool streams the request, sends `thinking-display-titles-2026-12-01`, and sets `thinking.display` to `"titles"`.